**A `not found` error when installing Claude Code on Alpine Linux**

On a default Alpine Linux system, the Claude Code install command stops with a `not found` error. The cause is two missing programs. For Alpine and other musl-based distributions, the installer needs both `bash` and `curl`, while Claude Code itself needs either `bash` or `zsh`. Alpine ships without `bash` and `curl`. Add them with `apk add bash curl`, then run the install command again.